An ethics committee member reads a protocol for a short trial with no mid-study look at the results and asks who can halt it if patients are harmed. The clinical-trial-protocol skill in Anthropic's life-sciences repository has wording for trials with no interim analyses planned. The protocol states that there are no formal efficacy or futility analyses, and that the study continues to full enrollment unless safety concerns arise. Safety oversight remains in place. Investigators monitor safety continuously, and a data and safety monitoring board (DSMB) or an SMC reviews aggregate data at a frequency the protocol fills in. The DSMB operates under a charter and may recommend termination, which answers the committee member's question.